**At what size does a job outgrow plain delegation in Claude Managed Agents? I assumed threads were unlimited.**

They aren't: a session holds at most 25 child threads at once. An agent that delegates to its roster, the agents listed in `subagents.predefined_agents`, gives each delegated piece its own thread. A task with 40 pieces would therefore have to run in batches.

Any task with more than 25 pieces always calls for a dynamic workflow run, in which the server executes a program that the agent writes to run many agents in phases. Turn that on with `multiagent: {"type": "multiagent_20261001", "workflows": {"type": "enabled"}}`, add a `system` prompt line saying when to start a run, and set a session budget. The type needs the `managed-agents-2026-04-01` beta header, and Amazon Bedrock doesn't accept it.